Ninety-seven minutes per week is the time the average user saved through summarization and recap features, according to a customer result on Anthropic's enterprise page. The customer builds on Claude Platform and credited its close collaboration with Anthropic for helping its Engineering and Product teams accelerate prototyping and model testing. That customer is Slack.